Nobody at the game studio can tell Tomás exactly which datasets exist. He joined as a data engineer last week with two assignments: make a list of what the studio already has in its AWS catalog, and set up managed tables for player statistics. He asks whether a Claude plugin touches both jobs.

The AWS Data Analytics plugin does, going by its listing in the Claude marketplace. For the first assignment, the listing says the plugin covers "AWS Glue Data Catalog inventory and asset discovery", that is, taking stock of what the catalog holds and finding data assets in it. For the second, it says the plugin covers "managed Iceberg tables on S3 Tables", where Iceberg is the kind of table and S3 Tables is the service the tables are on.

Tomás can read the listing at claude.com/marketplace/plugins/aws-data-analytics, which also has a "View source" link for the plugin source.